A client that needs to branch on why the server paused or denied a tool call under the `auto` policy of Claude Managed Agents (beta) has a dedicated value to read. It suits client logic and audit records, and it is not meant to be shown to end users. That value is `reason_code`, present for `ask` and `deny` outcomes inside `evaluation.evaluated_permission`. The neighboring `type` mirrors the top-level `evaluated_permission`, so either field gives the outcome. A high-risk denial has this `evaluation` object:

```json
{"type": "auto", "evaluated_permission": {"type": "deny", "reason_code": "high_risk"}}
```